**Matching clinical trial sites to enrollment goals during protocol planning**

During protocol planning for a clinical trial, Intelligent Trials customers can use Claude to predict which sites align with their enrollment goals. This capability comes from Medidata's MCP Connector for Claude, which appears in the Claude marketplace as clinical trial software and site ranking tools. Within the connector, the tool that makes the prediction is named Predictive Site Ranking.